**Q: Total newcomer: I sent the Claude API just a `messages` array to see what would happen and got `invalid_request_error`. What else does it need?**

It also needs `model` and `max_tokens`. Together with `messages`, those are the required parameters, and leaving out any of the three returns HTTP 400 `invalid_request_error`. A missing `max_tokens`, for example, produces the message `max_tokens: Field required`. Resending the same body will not help, since a 400 is not retryable. The recommended fix is to validate the request structure before sending it:

- `model` is a valid model ID.
- `max_tokens` is a positive integer.
- `messages` contains at least one entry.